# Claude Code on cloud providers: what version 2.1.347 brought, and where

Features reach Bedrock, Vertex, Foundry and gateways under different conditions. This comparison covers Claude Code 2.1.347 (December 14, 2026).

| Change | Where it applied | Condition or control |
|---|---|---|
| Skills from MCP servers (beta) | Bedrock, Vertex, Foundry and other clouds, but not `claude -p` | An admin must set `disableDirectMcpSkills` to `false` in managed settings |
| MCP tasks | VS Code and Claude Desktop on Bedrock, Vertex and Foundry | `CLAUDE_CODE_DISABLE_MCP_TASKS=1` turns them off |
| Better `/effort` and `ultrathink` | Bedrock, Google Cloud, Claude apps gateway | Newer models |
| New recovery from 400 errors | Gateways, Bedrock, Vertex, Foundry | Features stay off until `/clear` |
| First-response wait of 5 minutes | Custom base URLs, gateways, Bedrock, Vertex, Foundry | Raise `CLAUDE_STREAM_IDLE_TIMEOUT_MS` to wait longer |

MCP tasks are long-running tool calls. The same release also added them to forks and to subagents in VS Code and Claude Desktop. The two MCP rows work in opposite directions: skills needed an admin to opt in, and tasks came with a variable for opting out.

The effort improvement had two parts. With newer models, changing effort keeps the prompt cache, and `ultrathink` runs its turn at xhigh effort.

After an unexplained 400 error, Claude Code retries a single time and then switches off optional API features. The wait for a first response had previously ended at 5 to 6 minutes.